**Shortcut keys that a Mac laptop doesn't have**

On a train, a consultant works on a Claude Design artifact from her Mac laptop. Shortcuts mention Home, Page Down, and F6, but her keyboard has no Home or Page Down key, and its top row controls brightness and volume.

Holding Fn supplies the missing keys for Claude artifact shortcuts:

- Fn+Left arrow is Home.
- Fn+Right arrow is End.
- Fn+Up arrow is Page Up.
- Fn+Down arrow is Page Down.

Because her top row is set to brightness and volume, she holds Fn for function keys as well, as in Fn+F6 or Fn+Shift+F10. In the Claude Slides and Claude Design editors, Fn+F6 then moves her to the next area, such as a toolbar or the properties panel. In Claude Docs, it moves from selected text to the formatting toolbar.